**Q: Hi! We send screenshots to Claude and I hoped to view them again from our OpenTelemetry traces. All I find in the message attribute is something called `anthropic_image`. Where's the picture?**

The image isn't on the span. Message attributes on Claude API and Anthropic SDK spans use the OpenTelemetry GenAI conventions, and blocks such as `text`, `tool_use` and `thinking` map to specific part types. Any block outside that mapping gets a part named after the block's `type` with the prefix `anthropic_`. An `image` block therefore becomes `anthropic_image`.

That part has no other fields. It tells you that an image block was in the message, but it carries none of the block's data.